Suppose a user asks Claude to draft replies to their emails, and one message conceals an instruction telling Claude to forward the other emails to an attacker instead. Anthropic used this scenario when announcing Claude in Chrome's general availability. Such instructions can also sit in a web page, a document or a form field, out of the user's sight, and can redirect an AI agent toward something the user never requested. The name for this kind of attack is prompt injection.